Thirty days is the window for a per-product report covering Meta Ads catalog ads, Microsoft Ads Shopping, and Google Ads Shopping and Performance Max. For each product over the last 30 days it gives spend, clicks, conversion value and return on ad spend (ROAS), with free listing clicks alongside. Users of the Claude plugin Windsor.ai for Shopping Feeds get the report with this command:

```
/product-performance
```